The Claude Academy course "AI Fluency for creative work" is divided into seven parts, which run in this order:

1. Introduction
2. The Creative Lenses
3. The AI Fluency Framework
4. The Inner Loop
5. The Outer Loop
6. Putting it all together
7. Conclusion and badge

The Introduction holds the lesson "Welcome to AI Fluency for creative work", and "Conclusion and badge" holds the course quiz and the completion badge.